A curriculum designer wants Claude to turn a textbook chapter into objectives, then lessons, then quizzes. He also worries that colleagues will expect the same setup to grade student work, which it was never meant to do. Anthropic's November 19, 2025 guide to creating Skills, custom instructions written in a SKILL.md file, addresses both concerns.

Complex workflows should be broken into discrete phases with clear inputs and outputs, so his objectives become the output of one phase and the input of the next. The instructions should include concrete examples showing correct usage. They should also specify what the skill cannot do, which the guide says prevents misuse and manages expectations; grading goes on that list. Finally, a SKILL.md file can include additional reference files and assets for more clarity and guidance, such as a finished sample lesson.